**Early tickets still on record after two history resets**

TICKET-1 and TICKET-2 were finished before a support agent's history was first cleared, yet their records were still present after it was cleared a second time. The Claude Cookbook showed this on November 24, 2025: the later summary repeated the task overview and both records from the earlier one, and extended them with TICKET-3, TICKET-4 and the unfinished TICKET-5. These cumulative summaries were generated by SDK-based compaction, switched on through the `compaction_control` parameter of the beta tool runner (`client.beta.messages.tool_runner`) in the Anthropic Python SDK, version 0.74.1 or later. For agents on Opus 4.6, the advice is to use server-side compaction.